**Q: `web_search_enabled` is false for our organization. That shuts off web search in Claude Code too, correct?**

No. Claude Code is outside this setting's scope. The boolean `web_search_enabled`, returned in the `settings` array by the Claude Compliance API endpoint `GET /v1/compliance/organizations/{organization_id}/settings`, reports whether Claude can search the web in chat and in Cowork. It corresponds to the admin setting "Web search". A false value therefore tells you that web search is off in those two places, and it gives no information about Claude Code either way. If you are building a report from this endpoint, label the field as covering chat and Cowork so that readers don't take it as a switch for every Claude product.